Markup that a Claude app returns in the text of a reply can be viewed rendered, not just as code, in the claude-api skill's full eval report (`build-report.mjs`). Three conditions have to hold: the block is fenced as `html`, `svg` or `json`, it sits in an assistant turn's `content`, and that turn has no attachments. If the turn does carry attachments, the viewer hides the control. The control, added automatically when the conditions are met, is the "> Render" toggle.